`downloads.claude.ai` is the host from which Claude Desktop on third-party (3P) downloads two components: the VM workspace bundle and the Claude CLI binary, which is the agent helper. The app downloads them whenever a device does not have the versions that the app needs. A failed download is one thing to check if the app opens normally but chats, tasks, and Code sessions fail to start.